A developer who has many prompts to run through Claude can send them together instead of making one Messages API call for each. The feature built for processing multiple Messages API requests at once is the Message Batches API. Work is submitted by gathering the Message creation requests into one batch and sending it with an HTTP POST to the path below, which the Claude API's beta reference calls Create a Message Batch:

```
POST /v1/messages/batches
```